Last night the network team at a ski resort operator switched outbound traffic to the company's proxy, and the developer of its lift-status server wants a sign that Anthropic still admits the connection. The server reaches Claude Enterprise through an MCP tunnel, whose tunnel client is the part of the tunnel stack that connects to Anthropic, now through the network's HTTP forward proxy.

The sign is in the tunnel client's log. A `relay authenticated` line shows that Anthropic accepted the connect token, one of the tunnel's tokens. On Docker Compose, the search runs in the deployment directory:

```bash
docker compose logs tunnel-client | grep -E "relay authenticated|at capacity"
```

The line doesn't show which route the client took. A tunnel client without the forward proxy's address connects directly and passes this check too, so the route is confirmed separately with the client's `doctor` command.